**Revision window for Get Per-User Cost values**

`GET /v1/organizations/analytics/user_cost_report`, the legacy Claude Enterprise per-user cost report, returns values that are not final at first. They can be revised as late events arrive and as reconciliation runs. The window for revisions stays open until about 7 days after the end of the calendar month in which the usage falls. Values for October 1, for example, can change until about November 7.